Automatic placement is one of two ways to position the prompt caching marker in a Claude Messages API request. The manual way attaches the marker to the last block of the stable prefix, meaning the opening content that repeats between calls. The automatic way lets the API put it on the last cacheable block, and it is triggered by a top-level `"cache_control"` in the request body.

```json
{
  "model": "claude-opus-5-6",
  "max_tokens": 16000,
  "system": [{"type": "text", "text": "<long style guide...>"}],
  "messages": [{"role": "user", "content": "List the rules about headings"}],
  "cache_control": {"type": "ephemeral"}
}
```